# Glossary: Terms for Async Tools in the Claude API

**Async call.** A custom tool call that the application answers right away and finishes later. It requires a model that supports async tools.

**`status`.** A field of a `tool_result` block with three possible values, listed next.

**`running`.** The work continues and the call can receive more results. No other value does this.

**`completed`.** The call is over.

**`failed`.** The call is over and ended in an error.

**Late result.** A further `tool_result` that carries the `tool_use_id` of an earlier call that was left running.

**Wait tool.** The tool that Claude calls to wait for a result. Its smallest entry in `tools` is:

```json
{ "type": "wait_20261101", "name": "wait" }
```

Neither value can be changed. Two fields are optional: `cache_control`, as for any tool, and `max_wait_seconds`.

**`max_wait_seconds`.** The upper limit on one wait, an integer between `1` and `86400` seconds. Claude is told the value, but the API leaves enforcement to the application.

**Reference.** A short label for an async call, placed in the text that the API adds to results. Claude is its only user, and the application neither sends nor parses it. Don't confuse it with the call's `id`. Whoever can read Claude's responses or thinking may see it, so it proves nothing about whether a result is real.

**Excluded call.** A call that can't be async. The group covers calls to server tools, calls to MCP connector tools, calls to the wait tool itself, calls made by Claude's code in programmatic tool calling, and calls whose result contains `tool_reference` blocks. It also covers Anthropic-schema client tools, such as bash, and tools that the request has stopped defining.